**I only want a look at the self-hosted Claude Managed Agents console on my laptop. Must I wire up a real identity provider first?**

Not for a trial on one machine. The self-hosted Claude Managed Agents release includes a mock sign-in provider, and using it is the alternative to the administrator's sign-in setup when you want to try the console on a single machine.

The setup that it stands in for has three parts: configuring single sign-on with the terminal login, serving the console over HTTPS through a TLS-terminating proxy in front of port 8400, and adding the console's address to the application in your identity provider. An administrator does that once for the server.